Picture two `user` messages in a row in a Claude Messages API request with async tools: the first holds only text or an image, and the second holds a late result, meaning another `tool_result` for a call that was previously answered as running. The developer either relocates the first message's content behind the results or removes it altogether. Either edit resolves this form of the error `` `tool_result` blocks must come before other content ``.